# True or false: operating Inference hooks

Inference hooks let a Claude Enterprise organization route prompts and tool calls to its own AI security server for an allow or deny verdict. Test each belief below before changing settings, which requires the `organization:manage` permission held only by the Owner and Primary owner roles.

**"Old and new signing secrets both stay in use for a grace period."** False. **Rotate secret**, under **Request signing**, cuts over immediately. The new secret is shown one time, the previous one can't be retrieved afterward, and no request carries signatures from both.

**"So nothing signed with the old secret reaches my server after I click."** Also false. Such requests can keep arriving briefly, and the server has to cope with the switchover.

**"The first secret comes from the same button."** True. Until a secret exists, the button is labeled **Generate secret**.

**"Turning off Enforce verdicts takes effect instantly."** False. Checks stop within about a minute, and after that nothing goes to the server. Requests already in flight finish under the earlier setting.

**"I can pause enforcement and keep editing settings."** True. The settings page remains available with **Enforce verdicts** off, which makes this switch the way to pause while you work on the server.

**"If I pause it, Anthropic turns it back on once my server looks healthy."** False. Automatic recovery exists only for circuit breaker trips, which are caused by sustained server failures. A manual pause lasts until you switch **Enforce verdicts** on again.

**"The Activity Feed shows only denials."** False. It also holds configuration changes, breaker trips, and requests that went ahead uninspected for lack of a verdict (the last only while enforcing with **Mode** at **Allow the request**). Denial entries carry identifiers you can join to your own system's records.